**Editing Claude Code prompts with vim keys**

If you want motions such as `h`, `j`, `k` and `l` and vim's modal editing while writing prompts, Claude Code supports them. There are two ways to switch them on. The interactive route is `/config` → Editor mode. The file route is setting `"editorMode": "vim"` in `~/.claude/settings.json`. Either one enables what Claude Code calls vim editor mode.